# Code review: a Bash logger next to a guardrail hook

**Change under review:** two `PreToolUse` hooks in a Claude Code settings file. `PreToolUse` fires before a tool call executes and can block the call.

```json
{
  "hooks": {
    "PreToolUse": [
      {
        "matcher": "Bash",
        "hooks": [
          {
            "type": "command",
            "command": "jq -r .tool_input.command >> ~/.claude/bash.log"
          },
          {
            "type": "command",
            "command": "\"$CLAUDE_PROJECT_DIR\"/.claude/hooks/block-rm-rf.sh"
          }
        ]
      }
    ]
  }
}
```

**Author's description:** "The script exits 2 on `rm -rf`, so `bash.log` lists only the commands that ran."

**Comment 1: the exit codes are right.** Both hooks signal through exit codes alone. The logger exits 0, which reports no decision. The guardrail exits 2, which denies the tool call: Claude Code blocks the command and shows Claude the guardrail's stderr, so the script should write its reason there.

**Comment 2: the block holds.** When several `PreToolUse` hooks return a permission decision for one call, Claude Code applies the most restrictive, ranked `deny`, `defer`, `ask`, `allow`. The guardrail's deny takes precedence, and an `allow` from a hook added later could not outrank it.

**Comment 3: the claim about the log is wrong.** Claude Code runs all hooks that match an event in parallel, so the logger does not wait for the guardrail. If Claude tries `rm -rf /tmp/build`, the command is blocked, yet the line still lands in `~/.claude/bash.log`. One hook's `deny` cannot be trusted to suppress another hook's side effects. Please describe the file as a log of attempted commands.